The product-market fit diagnostic in the MVP (minimum viable product) stage chapter of Anthropic's "The Founder's Playbook: Building an AI-Native Startup" takes three inputs. The founder feeds Claude their retention data, their user feedback, and their original problem hypothesis. The guide recommends this exercise when three or more iteration cycles have passed without meaningful movement toward the founder's product-market fit benchmarks, and Claude works from those three materials to answer the founder's diagnostic questions.